**`actor` in Claude Code Usage Report records**

`actor` appears in every record of the Claude Code Usage Report (Claude API, beta endpoint `GET /v1/organizations/usage_report/claude_code`) and identifies who performed the Claude Code actions. It takes one of two shapes. A `UserActor` has `type: "user_actor"` and an `email_address` for the user. An `APIActor` has `type: "api_actor"` and an `api_key_name` naming the API key that was used.

```json
"actor": {
  "email_address": "user@example.com",
  "type": "user_actor"
}
```